`block.thinking` and `block.text` hold the two parts of a Claude API response that used thinking. In the Python SDK, each item in `response.content` has a `type`. A block whose type is `"thinking"` carries the reasoning in `block.thinking`, and a block whose type is `"text"` carries the answer in `block.text`. Checking the type first tells the code which attribute to read.

```python
for block in response.content:
    if block.type == "thinking":
        print(f"Thinking: {block.thinking}")
    elif block.type == "text":
        print(f"Response: {block.text}")
```